"What number do I send for a calendar day?" asks a clinic's scheduling engineer, who needs to filter appointments in Snowflake by date and by exact time through an HTTP request.

The unit depends on the binding type, according to the Snowflake SQL API v2 reference in the snowflake-api skill of Anthropic's claude-tag-plugins repository. A binding is a typed string value that fills a `?` placeholder. A `DATE` binding is milliseconds since epoch. `TIME`, `TIMESTAMP_LTZ` and `TIMESTAMP_NTZ` bindings are nanoseconds since epoch. `TIMESTAMP_TZ` takes the form `"<nanoseconds-since-epoch> <offset-minutes>"`. All of them are sent as strings.

If she would rather skip the arithmetic, she can bind a human-readable date or time literal with type `TEXT` and let Snowflake auto-detect the format:

```json
"bindings": { "1": {"type": "TEXT", "value": "2020-01-01"} }
```